A customer quality engineer has found the callout on the drawing that a batch of plates failed, and asks how to record it so the root cause work can begin. In the NCR contract of Anthropic's claude-for-manufacturing plugin, the nonconformance report (NCR) holds this in `requirement_cited`, the field that gates the chain and is required to proceed. It is an object with five keys, shown in the contract's example:

```yaml
requirement_cited:
  source: "customer drawing"
  document: "4471-B-drawing.pdf"
  locator: "p2, datum B, 4x mounting holes"
  characteristic: "true position"
  stated_value: "0.002 in max"
```

The field may be null only when `requirement_not_locatable`, a required boolean, is true, meaning the requirement could not be found. When the cited requirement is missing, the `root-cause-capa` skill blocks and points back to `ncr-writeup`.